**Q: Can Claude Code run without me starting it? I'd like some jobs on a timer, and others kicked off from our own tooling.**

Cloud scheduled tasks cover both cases. Despite the name, they aren't limited to timers: Claude Code cloud scheduled tasks automate work on a schedule, through an API call, or in response to GitHub events. Your timed jobs fit the schedule trigger, and your tooling can use the API call. Each scheduled or triggered run executes as a cloud session, which is a Claude Code session on cloud infrastructure. Cloud sessions share rate limits with all other Claude and Claude Code usage in your account, so factor these runs into your usage.